**The instruction file keeps growing and the failures remain**

Several rounds of added wording have not fixed a recurring mistake in a Claude app's eval cases. More text is only one possible next move. A small script the agent can rely on, a snippet of code, or a fully worked example might lead the model to the right behavior more effectively. Whenever that is the case, the `/claude-api hillclimb` workflow calls for writing the helper script, snippet or example as the round's change instead of further prose.